**Q: My Prettier hook in Claude Code must be broken. Claude edits a file and there's no message about formatting.**

Silence doesn't mean failure. When a `PostToolUse` hook like this one (matcher `Edit|Write`) succeeds, Claude Code shows nothing in the conversation:

```bash
f=$(jq -r '.tool_input.file_path') && npx prettier --write --ignore-unknown "$f"
```

The evidence is in the edited file. For a quick test, ask Claude to add a line with single-quoted strings to a JavaScript file, then open that file. Prettier's default settings rewrite single quotes to double quotes, so double-quoted strings show that the hook ran. The test assumes those defaults are in effect for your project.